Reaching the end of a Claude Enterprise organization's on-machine sessions in the Compliance API is signaled by a `null` value in `next_page`, not by a `has_more` flag, which `GET /v1/compliance/apps/sessions/local` never returns. Until then, each non-null token goes back as `page` on the following call, and there is no way to step backward. Allow no more than 24 hours from start to finish. Past that point the server still honors the cursor, yet checks it against the retention boundary as it stands now, so sessions whose earliest retained activity is close to expiring may be passed over.